**How to give Claude a Python function as a tool**

Tool use, also called function calling, lets Claude request a call to a function that you supply. The Anthropic Python SDK has helpers that define and run such tools as pure Python functions.

1. Import the decorator with `from anthropic import Anthropic, beta_tool`.
2. Write the function with type annotations and a docstring, and place `@beta_tool` above it. The decorator builds the tool schema from the signature and the docstring.
3. Create a runner with `client.beta.messages.tool_runner`, which lives in the client's `beta` namespace, and list the decorated function in `tools`.
4. Loop over the runner.

```python
import json
from anthropic import Anthropic, beta_tool

client = Anthropic()


@beta_tool
def get_weather(location: str) -> str:
    """Get the weather for a given location.

    Args:
        location: The city and state, for example, San Francisco, CA
    Returns:
        A JSON-encoded string with the location, temperature, and weather condition.
    """
    return json.dumps(
        {"location": location, "temperature": "68°F", "condition": "Sunny"}
    )


runner = client.beta.messages.tool_runner(
    max_tokens=1024,
    model="claude-opus-5-6",
    tools=[get_weather],
    messages=[
        {"role": "user", "content": "What is the weather in SF?"},
    ],
)
for message in runner:
    print(message)
```

Each pass through the `for` loop sends one API request. When a response contains a call to a tool from the `tools` list, the runner executes that function and hands its result back to the model on the following iteration. Your code therefore does not need to dispatch `get_weather` itself or send its result back by hand.